**Health Data Avatar transcription looks wrong. Fixable?**

Yes, according to the Claude marketplace listing for Health Data Avatar (HDA), the plugin that connects Claude to a user's health history. The listing says users can review and edit the transcriptions of their medical files at any time. It also says a transcription can be compared with the original, which gives you a way to check a doubtful line against the document it came from before changing it. Beyond corrections, the listing describes users continuously enriching their health history "so nothing gets lost."